**Q: I already have `reviewer_agent` and `test_writer_agent` in Python. How do I wire them under one Claude Managed Agents agent, and will it use only those two?**

List them in `subagents.predefined_agents` when you create the agent with the Python SDK:

```python
lead_agent = client.beta.agents.create(
    name="Engineering Lead",
    model="claude-opus-5-6",
    system="You coordinate engineering work. Delegate code review to the reviewer agent and test writing to the test agent.",
    tools=[
        {"type": "agent_toolset_20260401"},
    ],
    multiagent={
        "type": "multiagent_20261001",
        "subagents": {
            "type": "enabled",
            "predefined_agents": [
                {"type": "agent", "id": reviewer_agent.id},
                {"type": "agent", "id": test_writer_agent.id},
            ],
        },
    },
)
```

It isn't limited to those two. The `multiagent_20261001` type enables two more things by default: inline agents, which are unsaved agents defined during delegation, and dynamic workflows, which run many agents in the background. Both remain available until you turn them off. Managed Agents is in beta, and this type isn't available on Amazon Bedrock.